The `quote-build` skill in Anthropic's Claude for Manufacturing plugin instructs Claude always to state the date of the material price it uses. The reason given is that material markets move, so a quote built on a price as of eight months ago is a different number from one built last week. Where the price is volatile, Claude is to say so and add a validity caveat to the quote.